# Attribution on Claude Platform: who made the request, and for whom

Two questions about a Claude API request are easy to confuse. One asks which person or system inside your organization generated the cost. The other asks which of your outside customers the request served. October 2026 brought a separate feature for each.

**Inside the organization.** The Usage and Cost Analytics API launched in beta on October 29, 2026, for Claude Console and Claude Enterprise organizations. Requests need the `analytics-usage-cost-2026-08-24` beta header. Token usage comes from `/v1/organizations/analytics/usage`, and cost comes from `/v1/organizations/analytics/cost`. Results can be filtered and grouped by dimensions such as model, workspace, API key, and the user or service account behind each request. On the same date the earlier Usage and Cost API became a legacy API, although it remained supported.

**Outside the organization.** User profiles launched on October 20, 2026. A user profile tells Anthropic which of your end customers an API request is for. The feature was aimed at operators of platforms and gateways and at resellers of API access, because a safety enforcement action can then apply to one end customer and not to the whole organization. The `/v1/user_profiles` endpoints were supported in the SDK and the `ant` CLI.

A day later, on October 21, profiles gained the fields `enforcement_status` and `enforcement_actions`, which show whether Anthropic has restricted or banned that customer. A new list filter, `enforcement_status[]`, finds the profiles that have an open restriction or ban.

A tutoring platform illustrates the split. To learn which internal service account drove its spend, it queries the analytics cost endpoint and groups by that dimension. To learn which of its school customers Anthropic has restricted, it lists user profiles with the `enforcement_status[]` filter.